# Troubleshooting Claude Phone Verification

These entries cover problems with the texted verification code that new Claude accounts require at sign-up.

## Symptom: no text has arrived

A delay of a few minutes is possible. After more than five minutes, click "Try again," which resets the modal (the verification window). Enter your phone number once more and confirm that it is the right one.

## Symptom: still no text, or a sending error

If reentering the number brings no code, or if this message appears, the account has to be verified with a different phone number:

> Error sending code. Double check your phone number.

## Symptom: the code arrived but doesn't work

The codes are temporary, so first make sure that you typed the one you received most recently. To get a new one, restart verification with "Try again," and enter the new code right when it reaches your phone.

## Symptom: the number is already in use or was used too many times

**Cause:** three other Claude accounts have been verified with this number, and three is the maximum allowed per phone number.

**Fix, when you know the email addresses of those accounts:** log in to one of them and contact the Support team to ask for help unlinking the phone number from it. After Support unlinks it, the number can verify a different account.

**Alternative fix:** enter another phone number that hasn't been used for verification yet.